**Q: A friend at another company sent me their member-onboarding snippets for the Claude Admin API, token export and all. They use Claude Console and we have Claude Enterprise. Same recipe?**

It isn't the same recipe. The Admin API serves both kinds of organization, but its standard member and invite examples are run with a setup meant for Claude Console organizations: an access token in `ANTHROPIC_AUTH_TOKEN`, with `ANTHROPIC_API_KEY` unset. That is the setup your friend followed.

A Claude Enterprise organization follows Anthropic's User management samples instead when it invites people or adds, changes, or removes members. Start your script from those samples. Check the role names too, since Claude Enterprise has a different set of roles, including owners and a primary owner, while Claude Console has `user`, `claude_code_user`, `developer`, `billing` and `admin`.